Anthropic's Enterprise AI Transformation Guide for Retail asks executive leadership to assess the ROI, or return on investment, of AI in retail-specific terms. It names four such terms: conversion rates, customer lifetime value, inventory efficiency and operational cost reduction. This assessment is one part of the strategic decision-making that the guide recommends as the focus of AI training for executives such as the Chief Executive Officer and Chief Financial Officer.